# Code review: a cURL script that publishes a Plugin

The script under review calls Create Plugin in the Claude Plugins API for a Claude Enterprise organization. Authentication with an Admin API key is handled elsewhere and is not shown.

```bash
curl https://api.anthropic.com/v1/organizations/plugins \
  -F 'files=@SKILL.md' \
  -F 'release_notes=First release'
```

**Part name.** The server does not read a part named `files`. Each file part must be `files[]`.

**File path.** With one part per file, the part's filename is the file's path within the Plugin. Add `;filename=skills/review-pr/SKILL.md`. Alternatively, send a single `.zip` or `.plugin` archive containing all the files.

**Missing manifest.** The upload must include `.claude-plugin/plugin.json`. The Plugin's `name`, `display_name`, `description` and `manifest_version` all come from it. The author's local manifest uses the name `Review_PR`, which would be rejected: only lowercase letters (from any alphabet), digits, and hyphens are allowed, up to 64 characters, with no uppercase, spaces, underscores, or other punctuation. Use `review-pr`.

**Headers.** The request has neither `anthropic-beta` nor `anthropic-version`. The `anthropic-beta: ce-plugins-2026-09-01` header is optional, but a request without it has to send `anthropic-version`.

**Release notes.** This part is fine. `release_notes` is optional, allows up to 5,000 characters, is stored with the version, and appears in the version history in claude.ai.

Revised:

```bash
curl https://api.anthropic.com/v1/organizations/plugins \
  -H 'anthropic-beta: ce-plugins-2026-09-01' \
  -F 'files[]=@plugin.json;filename=.claude-plugin/plugin.json' \
  -F 'files[]=@SKILL.md;filename=skills/review-pr/SKILL.md' \
  -F 'release_notes=First release'
```